Swagger's listing in the Claude marketplace includes four tools for portals and seven for portal products. The portal tools are `list_portals`, `get_portal`, `create_portal` and `update_portal`. The portal product tools are `list_portal_products`, `get_portal_product`, `create_portal_product`, `update_portal_product`, `delete_portal_product`, `publish_portal_product` and `list_portal_product_sections`. The same listing says that Swagger can create, manage and publish documentation portals.